**Design note: controlling spend on Claude Fable 5.2 coding agents**

A coding agent tuned for an earlier model may carry several devices that affect cost. Anthropic found that some instructions and interventions from earlier models no longer work on Claude Fable 5.2, and that others add cost or side effects. This note reviews three of them.

**The budget display.** Suppose the harness tells the model in each prompt how many tokens the task may use and how many remain. For Claude Fable 5.2, the amount shown influences the amount spent. Anthropic's coding tests at `high` and `xhigh` effort gave equivalent performance for less money once a large budget was taken out. The design choice is to run the task suite without the display and compare. This result should not be extended to task budgets in the Claude API. Task budgets are a separate beta feature, and the tests examined only text in the prompt.

**The "think less" line.** An instruction like "answer directly without deliberating" was generally honored by Claude Fable 5.1. At `medium` effort or higher, it fails to stop Claude Fable 5.2 from thinking. The line should be removed, and a lower effort level should do the job in its place.

**Delegation prompts.** Subagents are additional agents that the model starts through a tool, and they can make up a large part of a session's cost. Text urging delegation may be spread over the system prompt, skills, and agent files. These files should be read ahead of migration, and unneeded lines cut if testing shows Claude Fable 5.2 delegating more than it should.